Keeping Claude requests in one named AWS region costs 10 percent more than global routing in Claude in Amazon Bedrock. That single-region behavior, intended for data-residency requirements, comes from a regional endpoint. When the boundary is a whole geography and requests may be routed among several regions inside it, the mechanism is an inference profile, which exists for AU, JP, EU, and US.